Answering one custom tool call in Claude Managed Agents (beta) can mean sending its ID twice under different field names, first with the decision and later with the output. In the TypeScript reference custom tool loop the pairing looks like this:

```typescript
{ type: "user.tool_confirmation", tool_use_id: call.id, result: "allow" }

{
  type: "user.custom_tool_result",
  custom_tool_use_id: call.id,
  content: [{ type: "text", text: text || "(no output)" }],
  is_error: isError
}
```

The decision may also be `"deny"`. Built-in and MCP calls are confirmed through `tool_use_id` too, while custom tool output uses `custom_tool_use_id`.